The Step 4 summary in the clinical-trial-protocol skill (Anthropic's healthcare plugin, repository anthropics/healthcare) is a concise report that Claude is told to display when the step ends. It covers the intervention name, protocol version and date, completion status, the sections generated, the operations file and its size, the sample size results, a DRAFT disclaimer, and the next step of proceeding to Step 5. The example gives the sample size results like this:

```
📊 Sample Size Calculation:
  • Primary Endpoint: [Endpoint name]
  • Sample Size Per Arm: [n_per_arm]
  • Total Enrollment Target: [adjusted_n_total]
  • Power: [power]%, Alpha: [alpha]
```